The `<info quarter="...">` XML tag in the Claude Cookbook recipe "Using Haiku as a sub-agent" wraps each Claude Haiku 5.5 report and labels it with its quarter. The combined text begins `<info quarter="Q4">…</info>` and continues with `<info quarter="Q3">…</info>`, so every extraction can be traced to its PDF. The Python code takes the label from the file name, where `info[0]` is the report text and `info[1]` is the PDF path:

```python
for info in extracted_info_list:
    extracted_info += (
        '<info quarter="' + info[1].split("/")[-1].split("_")[1] + '">' + info[0] + "</info>\n"
    )
```